A marketing coordinator at a wealth-management firm has the company's .potx file and wants to know what happens between handing it over and getting something reusable back. The ppt-template-creator skill in Anthropic's anthropics/financial-services repository follows seven steps:

1. The user provides the template, as .pptx or .potx.
2. The template is analyzed to extract layouts, placeholders and dimensions.
3. The skill is initialized with the `skill-creator` skill, which sets up its structure.
4. The .pptx is copied to `assets/template.pptx`.
5. SKILL.md is written with the PowerPoint-specific details.
6. A sample presentation is generated to validate the result.
7. The `skill-creator` skill packages everything into a .skill file.

Her .potx is an accepted input, and the end product is a skill, not a deck.